**Q: I lead training for our team and want to show people that I completed Teaching AI Fluency. I assumed a screenshot of my quiz score was the only proof I could offer. Is there anything better?**

Yes. Claude Academy gives you a verifiable link for the Teaching AI Fluency completion badge, so you can share that link instead of a screenshot. The condition is passing the course's final quiz, which takes a score of 80% or higher. Once you have passed, the badge is added to your account. From there you can view it yourself and share the verifiable link with your team or anyone else who asks whether you completed the course.